The `agent.yaml` file of Renewal Watcher, a Claude Managed Agent template in Anthropic's anthropics/claude-for-legal repository, contains a headless append. It instructs the agent to prepend the work-product header from the team's playbook. The template's README says to verify the header language with the team's GC (general counsel) before turning this on.